A translation-review tool on Claude Opus 5.6 passes every stored conversation through a text cleaner that rewrites characters in all string fields. Requests now fail with a 400, and turning on the setting that fixed a similar-looking error last month changes nothing.

The two errors share an opening clause: ``Invalid `signature` in `thinking` block``. What follows tells them apart. When the message goes on to say the block is "bound to a different conversation", the Claude API's history-editing check found a changed system prompt, tool list or earlier message, and `prefix_mismatch_behavior: "drop_block"` (beta `thinking-binding-controls-2026-08-01`) can help.

When that sentence is absent, the signature was tampered with. A tampered signature is always a 400, whatever `prefix_mismatch_behavior` is set to. The developer should look for code that alters thinking blocks, starting with the cleaner, and exclude them from it.